# Glossary: thread terms in Claude Managed Agents multiagent sessions

These terms apply to Claude Managed Agents, a beta feature used with the beta header `managed-agents-2026-04-01`. The beta runs on the Claude API, Amazon Bedrock, Claude Platform on AWS, and Claude Models on Google Cloud (Anthropic managed).

**Session.** A stateful resource in which one or more agents work. Its transcript persists until you delete it. Managed Agents is not eligible for zero data retention (ZDR); the one exception is self-hosted Managed Agents under Legacy ZDR.

**Session thread.** The place where one agent does its work in a multiagent session, and the place to look when you want that agent's activity in detail. Workflow runs create session threads as well.

**Primary thread.** The session-level event stream at `/v1/sessions/{session_id}/events/stream`. It condenses activity from every thread. You see when a subagent begins and finishes its work, and you see blocking events such as tool permission requests, but you do not see everything the subagent does.

**Child thread.** Any thread other than the primary thread. When you list a session's threads, the primary thread is in the list with `parent_thread_id` set to `null` (`None` in Python), and each remaining entry is a child.

**Subagent copy.** The primary thread's agent may call the same subagent several times over. Each copy gets a thread, so several threads can be associated with one `agent`. An agent's name therefore does not always identify a single thread.

**Run thread.** A thread that belongs to a workflow run. These are the only threads on which `workflow_run_id` has a value; on all others it is `null`.